A founder doing her own outbound asks about a startup she heard mentioned on a podcast. Nobody at her company has dealt with it, and the lookup in her Common Room workspace finds nothing.

The account-research skill in the partner-built Common Room plugin says that when a company isn't in Common Room, Claude should look it up in Prospector instead of stopping. Prospector holds only companies that aren't in the workspace, and reading it adds nothing to the workspace. Claude reaches this point after both an exact match and a partial match have failed, which means the company isn't in the workspace.

The Prospector lookup uses the company's domain. Since the founder gave only a name, the skill has Claude ask her for the domain before going on.